**Need Claude to reformat one spreadsheet export, just this once. Build a skill first?**

No. A custom skill, meaning a folder with a `SKILL.md` file of instructions that Claude loads when a task matches its description, is the wrong tool for a one-off job. Tell Claude what you want directly in the conversation and let it do the work there. Skills pay off on tasks that Claude does for you repeatedly and that you want handled the same way each time. If the same reformatting starts coming up again and again, and you find yourself repeating the same instructions, that is the point at which writing a skill makes sense.